**Questions and answers: what World Wide Technology's leaders said about Claude**

These answers come from three executives at World Wide Technology (WWT), a technology solutions provider, in Anthropic's customer case study.

**What was the biggest win?**
For Greg Schloemann, a VP in WWT's AI Transformation Office, it was pace. With Claude, WWT moves an idea to a prototype and then into production much faster than it otherwise would.

**How is sales operations changing?**
Sales operations, or Sales Ops, owns WWT's quoting process. Schloemann said that "Claude is starting to change how our Sales Ops team spends its time." His account was of an initial launch: it automates routine quotes, and that frees advisors to concentrate on "the complex, high-value work that needs a human touch."

**Did WWT expect employees to take up Claude so widely?**
Not entirely, according to Chad Bockert, SVP of the AI Transformation Office. "I don't think we fully anticipated the adoption that we would see across the workforce with Claude, especially around Cowork," he said, referring to Claude Cowork.

**What did WWT plan to do with hundreds of uses already running?**
The company's stated next step was to focus on the uses that deliver the most value to WWT and to its customers. Marc DeSantis, the Senior Director responsible for WWT's AI Center of Excellence, called the period so far "a year-long hackathon, for lack of a better term." He continued: "Now we're trying to figure out what levers we pull, what constraints we put in place, and what kind of governance we add to really focus on the efforts that are providing the most value to the organization."